**Q: New to this demo. What's the very first thing the agent sets up for Canopy, and how is the project laid out?**

Phase 0 of the Canopy build plan, from Anthropic's archived anthropics/riv2025-long-horizon-coding-agent-demo repository, is monorepo setup. The plan says the generated-app/ directory must be a monorepo, a single repository holding several packages, managed with npm workspaces.

The agent starts with a root package.json that declares five workspaces:

```json
{ "workspaces": ["shared", "backend", "frontend", "infrastructure", "e2e"] }
```

Next comes tsconfig.base.json with strict TypeScript settings. The agent then scaffolds every workspace directory with its own package.json file. The phase ends with a check that `npm install` resolves the workspace references, which matters because both frontend/ and backend/ depend on the shared/ package.